Most of the leads from Hassan's packaging-supply website arrive with a name and a work email but no company attached. He wants them judged on fit, and he does not want a surprise bill.

The lead-triage skill in Anthropic's small-business plugin reads industry and employee count from the company associated with each HubSpot lead. When leads have no associated company and a lead-data connector, Apollo or Clay, is connected, the skill can enrich them, filling in industry and size from the lead's email domain.

This enrichment is metered, so the skill sets conditions. It tells Claude to say how many rows it would enrich and what that costs in credits, and to run it only on the owner's yes for this run. An earlier yes from Hassan does not carry over. Nothing enriched is written back to the CRM from this skill.